**Changing who belongs to an RBAC group**

Taking a user out of a role-based access control (RBAC) group is a DELETE to /v1/organizations/rbac_groups/{rbac_group_id}/members/{user_id}, and in the Anthropic TypeScript SDK the first argument for it is the user ID, not the group ID. Adding a member (POST) and listing members (GET) use /v1/organizations/rbac_groups/{rbac_group_id}/members and start from the group ID. The methods are `remove`, `add` and `list` on `client.organization.rbacGroups.members`.

```ts
client.organization.rbacGroups.members.remove(userID, { ...params })    // -> DeletedRBACGroupMember
client.organization.rbacGroups.members.add(rbacGroupID, { ...params })  // -> RBACGroupMember
client.organization.rbacGroups.members.list(rbacGroupID, { ...params }) // -> RBACGroupMembersPageCursor
```